A pushed authorization request (PAR), standardized in RFC 9126, moves the authorization parameters into a back-end call. In Claude Platform OAuth (beta), your back end sends those parameters to `auth.claude.com` and receives a `request_uri`, which it then uses in the browser redirect. The PAR endpoint is `https://auth.claude.com/v1/oauth/par`. Linked billing, in which a customer links its Claude organization to your app for billing, requires PAR.